**No workspace-wide reply behavior in Claude Tag**

Setting a Slack workspace to `mention_only` so that its channels inherit it does not work in Claude Tag's beta Claude API: a workspace update carrying such a value is refused, and one carrying null has no effect. The workspace always shows null for this setting, and nothing is handed down between settings levels. A channel with nothing stored uses the mode chosen in Slack, falling back to `automatic` when none was chosen. The channel-only setting is `reply_mode`.